**Lecture notes: when the endpoint decides the Claude beta header**

An `anthropic-beta` header usually acts as a switch that adds an experimental feature to a Claude API request. A few beta APIs work differently. They are scoped to particular endpoints, and each request to those endpoints must carry a feature-specific beta name. Three rules describe them.

**Rule 1: the path selects the header.** On the Claude API, requests to `/v1/agents`, `/v1/sessions` and `/v1/environments` require `managed-agents-2026-04-01`. Requests to `/v1/tunnels` require `mcp-tunnels-2026-06-22`. Requests to `/v1/memory_stores`, including its sub-resources, require `agent-memory-2026-07-22`. The requirement holds for every call, not just the first.

**Rule 2: these headers do not always stack.** It is tempting to send all names everywhere, but on memory store endpoints `agent-memory-2026-07-22` is a replacement for `managed-agents-2026-04-01`. A Claude API memory store request that includes the two together returns a `400` error. The correct header for such a call is:

```http
anthropic-beta: agent-memory-2026-07-22
```

**Rule 3: the platform can change the answer.** Claude Managed Agents for Amazon Bedrock expects `managed-agents-2026-04-01` on its memory store endpoints, where the Claude API expects `agent-memory-2026-07-22`. Code that serves both therefore needs to know the platform as well as the path.

**Who does the work.** The Claude SDK's beta namespace, written `client.beta` in Python, adds the endpoint-scoped headers automatically and sends the correct one for each endpoint, which keeps SDK calls clear of the conflict in Rule 2. Only developers making raw HTTP requests add these headers by hand.

**Discussion question.** A shared HTTP helper appends `managed-agents-2026-04-01` to all traffic, and a memory module adds `agent-memory-2026-07-22`. Which Claude API calls break? The memory store calls do, with a `400`.